Whenever an answer reports sales, space, share or shopper figures, the Ask Vazen plugin for Claude has a skill intended for that situation. The matters it settles are how to show money, percentages, shares and counts, which chart colours and layout to use, and how to name the origin of the data. This skill, which governs the presentation of retail figures in Ask Vazen, is called present-retail-data.